One agent config in Claude Managed Agents can serve many end-users, teams or projects while each keeps separate persistent memory in its own store. Splitting memory this way also fits a session that pairs common reference material, attached read-only, with a user's own notes, attached read-write. The guiding question is whether the slices differ in owner or lifecycle. The feature behind this is memory stores (public beta), collections of text documents that last across sessions, and a single session can attach no more than 8 of them.